A finance systems lead at a food producer is asked whether the company is ready to finish its books in three business days. She needs a list to test readiness against.

The close-management skill in Anthropic's finance plugin names six prerequisites for a 3-day close:

- Automated recurring journal entries for depreciation, amortization and standard accruals.
- Continuous reconciliation during the month, rather than all of it at month-end.
- Automated intercompany elimination.
- Pre-close activities, such as cut-off and accrual estimates, completed before month-end.
- An empowered team with clear ownership and minimal handoffs.
- Real-time or near-real-time sub-system integration.

The accelerated calendar is heavy at the front: it puts all journal entries, all subledger reconciliations and the preliminary trial balance on T+1, the first business day after month-end. Qualified financial professionals should review close activities, because the skill does not provide financial advice.